A bare payroll total hides the assumptions behind it, leaving the business owner no way to notice a wrong one. Naming the assumption changes that: a note such as "applied weekly overtime, no daily rule on file" is said to take five seconds to correct. For this reason, Claude is instructed to report any rule it applied by default where the owner had stated none. The instruction closes the anomaly rules of payroll-prep, a skill in Anthropic's Small Business plugin.